An engineer at a grocery cooperative builds an internal status board. One tile is updated by hand: a colleague copies results from a settings page in claude.ai and notes what changed. The engineer wants to automate both parts.

Security posture data reached the Compliance API on November 5, 2026, in beta for Claude Enterprise organizations. It came in two forms.

For the current state, this endpoint returned an organization's Security posture results:

```
GET /v1/compliance/organizations/{organization_id}/security_posture
```

For history, the Activity Feed, the Compliance API's record of activities, captured changes to attestations on the **Security posture** page in claude.ai **Organization settings**.

The board's tile would call the endpoint with the cooperative's organization ID to show present results, and read the Activity Feed to list attestation changes.